**A branch-name notice regenerated on each request**

A coding harness tells its agents the current git branch through a system notice and recomputes that notice whenever it assembles a request. After a checkout, the old notice goes out with new text. For Claude API models with preserved thinking (Claude Fable 5.1, Opus 5.5+ and Claude Haiku 5.5, among others) this is a history edit, no different from rephrasing or removing the notice, and the reasoning after it becomes invalid. The sent text has to be saved and resent verbatim, for the main agent and each sub-agent, like every mid-conversation `role: "system"` message.